**From a specific failure to a general principle**

Learners who ask why their inventory agent failed an eval are meant to receive a thorough answer that ends at the broader principle behind the failure. Getting there can involve a line-by-line transcript reading, tallies of each named tool call, token cost calculations, and a side-by-side look at the original agent's prompt text and the skill file that corresponds to it. Such generosity is requested of Claude Code in the StockPilot workshop's CLAUDE.md, which says of explanation, "This is where you add the most value."